The internal-comms skill in Anthropic's anthropics/skills repository includes an instruction for requests that its guidelines don't fit. The skill has Claude identify the type of internal communication being requested and load a matching guideline file from its `examples/` directory. Its `SKILL.md` then adds a condition: "If the communication type doesn't match any existing guideline, ask for clarification or more context about the desired format." The question that Claude is told to raise concerns the format that is wanted.